A legal review or similar detailed document that omits needed points can result from brevity in the model's style. This happens rarely with Claude Opus 5.6, whose prose is tighter than that of Claude Opus 5.5. The remedy is a system prompt addition asking for full detail, meant for cases where the gap actually shows up.

```text
Do not set yourself a word, page or item target. Keep each point tight, but never shorten the work by leaving points out: the reader uses it as the full record and will not re-read the sources, so anything omitted is lost to them. Keep any summary short and let the body run as long as the material needs.
```